Before approving a new tool for the facilities team, an IT coordinator at a housing association that is an InHeat customer in the EU wants to know exactly what would be installed. He has been sent a link to a Claude plugin for the association's heating system and needs an inventory of its parts.

InHeat Control, a read-only plugin on the Claude marketplace for InHeat customers in the European Union, contains three components. The first is a connector named Inheat Control, which connects to ai.inheat.hu. The second is a skill called "control", a set of instructions that tells Claude how to answer questions about InHeat data with that connector and how to connect it. The third is the `/project-health` command, which produces a weekly health report for one InHeat project.